**Load test against self-hosted Claude Managed Agents: the 65th event stream on a session got a 429. Bug, or by design?**

By design. `limits.max_streams_per_session` (`CMA_LIMITS__MAX_STREAMS_PER_SESSION`) defaults to `64`, and once clients have that many event streams open, opening another returns a `429` error.

Two details shape the count. It covers the session and its threads together, so streams on a thread use up the same allowance. It is also measured on each server.

If real clients need more, set a larger number in the settings file, or use `0` for no limit, then restart the servers. If a client hit the cap by accident, check whether it leaves old streams open when it starts new ones.